**I assumed every Claude tool span had `gen_ai.conversation.id`, but mine from the SDK's Messages tool runner don't. Is that a bug?**

No. In the Anthropic SDK's Messages tool runner, OpenTelemetry tool spans get `gen_ai.conversation.id` only when you pass a conversation ID yourself; without one, the attribute is absent. The option is `conversation_id`, with these names in other languages:

- TypeScript, Java and PHP: `conversationId`
- C#: `ConversationId`
- Go: `option.WithOpenTelemetryConversationID()`

In a Managed Agents session, the attribute on a tool span is the session thread ID. The tool spans that the Claude API emits for a Messages API request don't carry `gen_ai.conversation.id` at all.